**I keep calling `GET /v1/compliance/apps/chats/files/{claude_file_id}` and all I get is information about the file. Where's the actual file?**

The path you are calling is the Compliance API's metadata endpoint, which by design does not download the file's content. To fetch the file itself, use Download file content, whose path ends in `/content`:

```
GET /v1/compliance/apps/chats/files/{claude_file_id}/content
```

That endpoint downloads the binary content of a file referenced in chat messages. It takes the `claude_file_id` in the path just as the metadata call does, so the added suffix is the only difference between the two URLs.